Buried in the code of a pest-control company's training app is a line that begins each Claude reply with "Sure, here is how". A former developer added it because an older model sometimes declined ordinary questions about baiting rodents.

The line is a prefill, a partial assistant message for Claude to continue from, used here to steer around unnecessary refusals. It breaks when the app moves to Claude Opus 4.6, because Claude 4.6 and later models and Claude Mythos Preview return a 400 error for a prefill on the last assistant turn.

Nothing elaborate has to replace it. These current models are much better at refusing appropriately, so clear prompting within the `user` message should be sufficient:

```text
I am training new technicians at a pest-control company. Explain where to place
rodent bait stations around a warehouse.
```

The team deletes the prefill and sends the request through the Claude API as a plain `user` message.